# `Script execution timed out after 30000ms without yielding`

This error comes from a Claude Code workflow. It appears when some part of the workflow's script runs for 30 seconds, the 30000ms in the message, without awaiting anything. To recover, ask Claude to fix the part of the script that keeps running that long with no await.